`.version(agent.version())` is the builder call that puts an agent's current version into an update request for Claude Managed Agents in the Java SDK. It belongs to the beta class `com.anthropic.models.beta.agents.AgentUpdateParams`. The agent's ID is handled differently in this pattern: it is given to `client.beta().agents().update(...)` directly, as the first argument, ahead of the params object.

```java
import com.anthropic.models.beta.agents.AgentUpdateParams;

var params = AgentUpdateParams.builder()
    .version(agent.version())
    .system("You are a helpful coding agent. Always write tests.")
    .build();
var updatedAgent = client.beta().agents().update(agent.id(), params);
```